**Reopening a browser conversation on another device**

A conversation that someone holds with Claude in the Chrome browser's side panel goes into their history, so they can open it again from their other devices. The panel also looks like Claude Cowork does on web and desktop. Both behaviors belong to the Cowork side panel of Claude in Chrome, in which the panel is a Claude Cowork session. Pro, Max, Ultra, and Team subscribers get this version, as do Enterprise users whose admin has turned it on.